To modify an agent that already exists in Claude Managed Agents (beta), a developer puts the agent's unique identifier into the URL path and sends a POST request. For an agent whose ID is `agent_011CZkYpogX7uDKUyvBTophP`, the path looks like this:

```
POST /v1/agents/agent_011CZkYpogX7uDKUyvBTophP
```

The identifier fills the `agent_id` path parameter, and what comes back is a `BetaManagedAgentsAgent` object, which is the Claude API's representation of a Managed Agents `agent`. This operation is named Update Agent.